**An annotated prompt: coverage-first bug finding with Claude Opus 4.8**

Below is recommended prompt language for a code reviewer built on Claude Opus 4.8, followed by notes on what each part does.

```text
Report every issue you find, including ones you are uncertain about or consider low-severity. Do not filter for importance or confidence at this stage - a separate verification step will do that. Your goal here is coverage: it is better to surface a finding that later gets filtered out than to silently drop a real bug. For each finding, include your confidence level and an estimated severity so a downstream filter can rank them.
```

*Sentence one* names the two categories that must not be held back: findings the model is unsure of and findings it rates as minor.

*Sentence two* removes filtering from the job and assigns it to a later step. That step does not have to exist for the prompt to be usable. Even so, actually moving confidence filtering out of the finding step often helps. If your review system does have a stage that verifies, deduplicates or ranks findings, say plainly to Claude Opus 4.8 that its role while finding is coverage and that filtering happens elsewhere.

*Sentence three* settles the trade-off. An extra finding that is discarded later is preferred over a real bug that never appears in the output.

*Sentence four* gives the model's judgment a place to go. Doubt about a finding, or a view that it is minor, becomes a label on the finding and is no longer a reason to omit it. Each report carries a confidence level and an estimated severity, which a downstream filter can use for ranking.